Colors on the persistent organization banner in Claude Desktop on 3P do not adjust to the app's theme; whatever #RRGGBB six-digit hex values are configured get used as is. With none given, the banner has #000000 text on an #F5F5F5 background. The wording is limited to one line of at most 200 characters, cut off if it overflows, and it becomes clickable when an HTTPS URL is supplied. These are the `textColor`, `backgroundColor`, `text` and optional `linkUrl` attributes of `banner` (since 1.7196.0), all ignored unless `enabled` is true.